Code execution and file creation integrates with Claude projects. Files stored in a project are accessible through Claude's computing environment, the sandbox where Claude writes and runs code, and they remain in context at the same time. As a result, Claude can refer to project files and use them in file creation workflows. The feature is offered on all Claude plans. Because projects are part of what Claude can read, they are also among the data a prompt injection attack could target, so monitor Claude while it works.